Intuition and ad hoc mentorship need not be a scientist's only guides when deciding what to work on. Finding new problems, weighing how likely a direction is to succeed against how much impact it could have, and changing course strategically after a roadblock can all be done in collaboration with Claude. The skill designed for that collaboration is called Scientific Problem Selection.